Signing in with Claude (beta) is set up in six steps. The first three produce an OAuth app in the Claude Console: choose a client type, create the app, and set up client authentication, a step that public clients skip. Step 4 is writing the sign-in code that uses the app. Step 5 is testing the integration, and Step 6 is publishing the app.